Unified Claude combines chats and longer tasks into one experience in Claude Desktop, and it is on by default. For each message sent from the home screen, it starts a task, which is a Cowork session. That has a HIPAA consequence in Claude Desktop on third-party (3P), the mode that uses an organization's own inference provider, when the provider is Microsoft Foundry. Cowork through Microsoft Foundry isn't an Eligible Service, even with the HIPAA configuration enabled, so protected health information (PHI) must be kept out of home-screen messages.